Two time limits, 24 hours and 72 hours, apply to storage outages in Enterprise Frontier Safeguards (EFS, in beta) on Claude Models on Google Cloud (Google managed). The first is the longest the grace period lasts before affected end customers' requests to EFS-covered models are refused. The second is how long a record can go unwritten before it is lost. A platform should restore access and notify its account team immediately when its EFS bucket becomes unavailable.